A company sells a contract-summarizing tool built on Claude Platform, and its sales team wants to promise every buyer the same no-storage option. The developer is asked to switch it on for all accounts at once.

That option is zero data retention (ZDR), and a platform has to check who qualifies before offering it. On Claude Platform, the platform's own customers are called end customers. An end customer is eligible when two things are both true: it has a direct agreement with the platform, and it meets Anthropic's eligibility criteria. A signed agreement without the criteria is not enough, and neither are the criteria without an agreement. The check applies to certain models, so for those models the developer sorts the buyers by eligibility first, and sales offers ZDR only to those who pass.